A platform administrator named Rhys oversees containers for three teams, each pushing images to a different host. All three now want their containerized Model Context Protocol (MCP) servers listed publicly, and Rhys needs to know whether any images must move first.

For Docker/OCI images, the MCP Registry (currently in preview) supports these container registries at present:

- Docker Hub (`docker.io`)
- GitHub Container Registry (`ghcr.io`)
- Quay.io (`quay.io`)
- Google Artifact Registry (any `*.pkg.dev` domain)
- Azure Container Registry (`*.azurecr.io`)
- Microsoft Container Registry (`mcr.microsoft.com`)

Rhys compares each team's image host with that list. The team on `ghcr.io` and the team on an `*.azurecr.io` address can be listed as they are, using `"registryType": "oci"` in `server.json`, the file describing each server. The third team's host is not among the six, so Rhys has them push the image to one that is.